Kwame maintains a nightly job at a game studio that matches the people on each Claude project against a staff roster. One morning the job fails on a row that describes an individual but has an empty identifier, and he suspects corrupted data.

The data is valid. In the Claude Compliance API's List project collaborators endpoint (`GET /v1/compliance/apps/projects/{project_id}/collaborators`), an entry with `type: "user"` is an individual user granted a role on the project. That person is identified by `user_id`, a tagged ID whose type is string or null. It is null when the user's account has since been deleted:

```json
{
  "granted_at": "2019-12-27T18:11:19.117Z",
  "role": "admin",
  "type": "user",
  "user_id": null
}
```

Kwame should let his job accept a null `user_id`, skip the roster lookup for that row and label it as a deleted account.